**Where the cheapest acceptable Claude configuration sits**

To locate the lowest-cost Claude setup that still meets a quality floor chosen in advance, look near the lower-left edge of the passing configurations. That geometry appears when model tiers, sorted by capability, form the rows and effort notches, from low to high, form the columns: the passing cells cluster in the upper right. This layout is the model × effort grid that a staircase walk searches.